**Using your own git workflow skills in Claude Code**

Developers who bring their own git workflow skills to Claude Code can clear the built-in git material out of Claude's context. Both the git status snapshot and the built-in instructions for commit and PR workflows are dropped. Assign `1` to the environment variable `CLAUDE_CODE_DISABLE_GIT_INSTRUCTIONS` to do this. The related `includeGitInstructions` setting yields to the variable whenever the variable is set.

```json
{
  "env": {
    "CLAUDE_CODE_DISABLE_GIT_INSTRUCTIONS": "1"
  }
}
```